Putting a Zoom meeting inside a Windows desktop application written in native C++ is the purpose of one particular Zoom SDK. Custom UI architecture with raw video/audio data is supported, and so are headless bots and deep integration with meeting features. This is the Zoom Meeting SDK for Windows, which the partner-built Zoom plugin in Anthropic's `knowledge-work-plugins` repository documents in its `zoom-meeting-sdk-windows` skill.